**Questions and answers about Unify for Claude**

*What is Unify, and where is it found?*
Unify is a plugin offered through the Claude marketplace, at claude.com/marketplace/plugins/unify. Its tagline reads: "Find, enrich, and sequence prospects from 40+ data sources." The listing adds that these three activities happen in one chat.

*What do "enrich" and "sequence" refer to?*
Enriching a contact means adding details to it, and the listing names verified emails and phone numbers. Sequencing refers to the personalized sequences that a user can draft for outreach to prospects.

*How many people and companies does it search?*
The listing states that Unify searches 1.1B+ people and 65M+ companies. That search runs across 40+ data providers, by the listing's account.

*What could a new user ask first?*
Two starting prompts are suggested. The one aimed at prospecting is "Find champions from my customer accounts who recently started new roles, get their verified emails and mobile numbers, and draft a sequence". It combines finding, enriching and sequencing in a single request.

*Is there a suggested prompt for reviewing a team's work?*
Yes. The second suggestion is "Show me the breakdown of tasks completed by reps over the last 30 days." Where the first prompt asks for new contacts and a draft, this one looks back at work that reps have already finished.

*Do any of the tools concern agents?*
Two tool names mention them: `list_agent_runs` and `cancel_agent`. The plugin also includes `answer_question` and `get_me`.